**The `ce-plugins-2026-09-01` beta and scan error values**

A Plugins API request that sends the `ce-plugins-2026-09-01` beta gets the `reason` values of an errored content scan with hyphens in place of underscores. The mapping for the `content_scan` object is:

| Underscore form | With the beta |
| --- | --- |
| `scan_invalid_archive` | `scan-invalid-archive` |
| `scan_did_not_finish` | `scan-did-not-finish` |
| `scan_unavailable` | `scan-unavailable` |

Match the hyphenated form in code that sends this beta.